**The font list won't cooperate with the pointer**

An agent working in LibreOffice may try to choose an entry from a dropdown with the mouse and not land on it. Certain UI elements, scrollbars included, can be hard to work by mouse movement for models that support desktop control, Claude Opus 5.5 being one. Changing the prompt is the thing to try: tell the model to use keyboard shortcuts for those elements. This advice applies to the computer use tool on the Claude API, which offers Claude keyboard control alongside screenshots and the mouse.